**I set `cleanupPeriodDays` in Claude Code's managed settings on our computers. Does Claude Desktop follow that value?**

It does under two conditions, following a change in Claude Desktop v5.11492.0 (2026-11-12). A `cleanupPeriodDays` value set on the computer in Claude Code's managed settings counts if server-managed settings set none, and if the person's own value isn't shorter. That personal value defaults to 30 days. As an example, a managed value of 20 meets the second condition for someone on the default, while a managed value of 60 does not, because 30 is shorter. The change did not apply to third-party deployments.